A debugging dashboard for a travel-planning agent draws each tool call next to its output. Its code assumes that the output is always the block right after the call, and some web lookups show up blank while orphaned results appear later.

On the Claude API, a `server_tool_use` block (a call to a tool that the API runs, such as web fetch) is linked to its result block by identifier. The result's `tool_use_id` matches the call's `id`, and position is no guide. When Claude calls a server tool together with a client tool that your code runs, the call arrives in one response and the result in a different one. That second response does not repeat the `server_tool_use` block. The dashboard should remember each `srvtoolu_` id across responses and attach a result when its `tool_use_id` matches.